If a stolen credential were used to invite outsiders, replace the IP allowlist or activate External Storage, a Claude Console organization could lose control of its access, its protections or its data. The Admin API groups requests with that kind of reach under the name sensitive actions and expects them to arrive with an `org:admin` access token, which has a short lifetime and so caps the damage from a leak. The user profile `data_controls` request is the exception on scope, taking `user:developer` or `workspace:developer`.